"I understand loosening an assumption in theory, but what does it look like on a real project?" asks a cancer immunology postdoc whose study has stalled.

A lecture example in the Problem Inversion Strategies reference, from the scientific-problem-selection skill of Anthropic's Bio-Research plugin, shows it. The example illustrates Unfix Parameters, the strategy of letting a fixed choice float. The stuck project was spatial transcriptomics of APC-T cell interactions in the tumor microenvironment, and three things were all fixed: technique, cell types and context.

Each one, once released, produces a new question. Unfixing the technique asks what else could measure these interactions. Unfixing the cell types asks what other interactions matter in tumors. Unfixing the context asks where else APC-T interactions matter. The postdoc can name the equivalent fixed choices in her own study and release them one at a time.